A planner is asked by a widower about a number in his estate plan. An approximate answer will not do, and the planner wants to be able to show which document the number came from.

Wealth.com spoke to this on Anthropic's Claude for Financial Advisors page. It said that estate and tax are the layers of a client's plan that have to be exact, and that advisors already trust Wealth.com as the system of record, meaning the authoritative store, for the estate and tax positions their clients actually have.

According to Wealth.com, "Inside Claude, that record can answer questions directly, with every figure tracing back to the source document that produced it." On that account, a planner whose firm keeps these positions in Wealth.com can put the question in Claude and follow each figure back to its originating document.